**Runtime dependencies of a Claude Agent SDK container**

The runtime dependency of a container that hosts the Claude Agent SDK is the language runtime of the SDK you use. For the Python SDK, that is Python 3.10+. For the TypeScript SDK, it is Node.js 18.14+. The container needs the runtime matching the SDK language in which the application is written.